The Bash tool, Browser use tool, Computer use tool, Memory tool, and Text editor tool all work with Claude in Amazon Bedrock, because its `bedrock-mantle` endpoint supports tool use through the Messages API. That support stops at server-side tools. Four of them are unavailable on `bedrock-mantle`: code execution, web search, web fetch, and advisor.